Individual usage is the user-level metric on the Usage tab of Claude Code analytics. It lists every team member by email address, together with the total lines of code that the member has accepted in the current month. The list can be searched for a specific user. Clicking the "Export" button generates a CSV file that holds members' email addresses and their total lines of code.